Mireille teaches an evening programming class and wants something her students can launch live to watch a library move from one language to another. Browsing Anthropic's GitHub repository anthropics/code-migration-kit-with-claude-code, she finds a folder of Python and JavaScript files under the examples directory and plans her lesson around executing them.

That plan needs changing. The `examples/run1-toml` folder holds run artifacts, meaning files preserved from an actual use of the Claude Code Migration Kit: its first dogfood run, when the kit was tried on a real migration. The folder's README says in plain terms that they are "not runnable demos." Mireille can still put `examples/run1-toml` on the projector as a record of what that first run left behind, but she should present it as material to read.